`allowed_domains` and `blocked_domains` are domain filters set on the `configs` entry of `web_search` or `web_fetch` in the Claude Managed Agents toolset `agent_toolset_20260401`. They control what a web tool can reach in any kind of environment. This matters because environments with `unrestricted` networking and self-hosted environments put no limit on these tools.

```json
{
  "type": "agent_toolset_20260401",
  "configs": [
    {
      "type": "web_fetch",
      "name": "web_fetch",
      "enabled": true,
      "allowed_domains": ["docs.example.com"]
    }
  ]
}
```